**Giving a code-review agent language-specific expertise**

A code reviewer that works independently but also follows the best practices of a given programming language can be built from two Claude features. The independence comes from making it a subagent, an agent with its own context and tool permissions. The language-specific practices come from Skills, which hold expertise any Claude instance can load. Anthropic offers this code-review case in "Skills explained" (March 5, 2026) as its illustration of when to use Skills and subagents together: whenever a subagent needs specialized expertise.